**Q: How did Wedia's CTO describe the core problem that led the company to automate image metadata?**

A: Olivier Grenet, CTO and co-founder of the digital asset management company Wedia, framed it as a search problem. In Anthropic's case study he said: "We have clients who produce thousands of images per month, 20,000 to 30,000 images. And we need to allow everyone to access and promote them." He then added, "The real issue is finding the image." Wedia therefore needed a way to generate accurate, detailed metadata for images automatically and at scale. Because its client base is global, the solution also had to support multiple languages. Wedia went on to integrate Claude for this work.